An archivist named Daniel wants to hand a model a very large collection of transcribed letters and get a long annotated summary in return. Before building the job, he needs two numbers: how much text the model can work with at once, and how long a single reply can be.

For Claude Sonnet 5, Anthropic lists a 1M token context window and 128K max output tokens. Tokens are the units in which the model counts text. The context window is the amount the model can take into account at once, here one million tokens. The output maximum caps what it writes in a response, here 128K tokens. Daniel should check his letters against the first number and the planned summary against the second. Anthropic included both figures among its notes for people migrating from Claude Sonnet 4.6.